A writer working in Google Docs may want to decide on Claude's rewording piece by piece. Asking Claude to put forward its text changes as cards makes that possible: the writer goes through them one at a time, accepting or rejecting each, much as with suggestions. This card-based review is a Docs capability of Claude for Google Workspace, which is in beta for Pro, Max, Ultra, Team, and Enterprise plans.